A technician at a small theatre looks after a computer that runs Resolume Wire. The show's designer asks him whether an AI assistant could assemble and adjust the node-based patches they make in Wire, working from typed requests and acting on the program while it runs. He needs to know whether their installation can support that.

The answer depends on the version number. According to its listing in the Claude marketplace, the Resolume Wire MCP Server lets AI assistants control Wire in real time, and it is meant for building and managing node-based patches through natural language. The listing states one condition: "Requires Resolume Wire 7.26+".

He looks up which version the theatre has. If it is 7.26 or later, the requirement is met, and he can follow the listing's "Add to Claude" link. An older copy of Wire falls short of the requirement and would need updating first.